A teammate messaged Tobias an install command for a Claude Code add-on, and the part after the `@` sign was a name he had never seen. The week before, he had installed `commit-commands@claude-plugins-official` without any preparation, so he wondered whether this one needed anything more.

It does. The name after `@` is the plugin's marketplace, the listing it is installed from. Claude Code adds Anthropic's official marketplace, `claude-plugins-official`, automatically the first time you start an interactive terminal session, which is why his earlier install worked straight away:

```text
/plugin install commit-commands@claude-plugins-official
```

Any other marketplace takes one extra step. When the `@` name isn't `claude-plugins-official`, Tobias has to add that marketplace to Claude Code first, and only then run his teammate's install command.